Suppose a self-hosted Claude Managed Agents server stops starting after someone adds an SMTP username to its settings file. The cause can be a missing required email setting. Setting any `mail` value except the password makes three settings a condition of startup, and the server has no default to fall back on for any of them. It needs to know which SMTP server to contact, which address the emails come from, and who gets the alerts. Those three values are `mail.host`, `mail.from` and `mail.recipients`.